The `timeout` option in the Anthropic TypeScript SDK has a side effect: any value, set on the client or on a single request, turns off the long-request check. That check throws an `AnthropicError` for non-streaming Messages requests whose `max_tokens` is greater than 21,333.

```typescript
const client = new Anthropic({
  timeout: 60 * 1000 // milliseconds; any value disables the check
});
```

Treat this as the last choice. Use it only if you can neither stream the response nor lower `max_tokens` to 21,333 or less.